The goal here is a single Claude API call in which Claude Fable 5.2 goes first and `claude-opus-4-8` takes over on a policy decline. In TypeScript, the request keeps its usual `model`, `max_tokens` and `messages`, adds the beta value `server-side-fallback-2026-07-01`, and lists the rescue model under `fallbacks`. All of it is passed to `client.beta.messages.create`:

```typescript
const response = await client.beta.messages.create({
  betas: ["server-side-fallback-2026-07-01"],
  model: "claude-fable-5-2",
  fallbacks: [{ model: "claude-opus-4-8" }],
  max_tokens: 16000,
  messages: [{ role: "user", content: "Summarize this lab protocol." }],
});
```

Batch jobs are an exception: the Batches API rejects the parameter.